**Q: Where do I change our search vendor or the list of open source licenses that block a release in the ip-legal plugin?**

Run `/ip-legal:customize`, the skill in the ip-legal plugin of Anthropic's claude-for-legal repository that adjusts an existing IP practice profile. Search vendors are under Clearance and FTO (freedom to operate), a section that also holds clearance confidence thresholds and the FTO opinion format. Licenses that block shipping are under OSS review (open source software review), where they are called ship-blocker licenses. That section additionally covers license tier policies and the review cadence for new dependencies.